# Troubleshooting an Application Server That Uses Claude with MCP

These entries cover an application server that calls Claude and reaches tools through the Model Context Protocol (MCP). The MCP client is the component in your server that talks to an MCP server, and the MCP server is the component that provides and runs tools.

**The first request to Claude contains only the user's question.**
The tool discovery step is missing. Your server has to learn which tools are available before it calls Claude. Have it ask the MCP client for the tools. The client sends a `ListToolsRequest`, which in effect asks the MCP server "what tools do you provide?", and the reply is a `ListToolsResult` holding the complete list. Send Claude that list along with the question.

**Claude returned a tool use request, and your server has no function of its own for that tool.**
None is needed. With MCP, your application server does not execute tools directly, because execution belongs to the MCP server. Ask the MCP client to run the tool with the arguments that Claude specified. The client then sends a `CallToolRequest`, which tells the MCP server to run that specific tool with those arguments, and the outcome of the run comes back in a `CallToolResult`.

**The tool ran, but the user never received an answer.**
Check what happens after the result arrives. The MCP client passes the tool result to your application server, and the flow continues from there. Your server must send the result to Claude as part of a follow-up message. Claude then has the information it needs to write the final response, and your server relays that response to the user.